Routines in a Claude Tag direct message (DM), the recurring posts a user has set up such as morning prep notes, are managed by talking to Claude. When asked, Claude lists the routines the user set up in that DM. To change a routine, the user describes the change. To stop a routine, the user names it.